A contract-review script that uses the Claude Files API should store its PDF one time, work with it, and leave nothing behind, since files persist until deleted or until an optional expiry. In Python the stored file's ID, `uploaded.id`, goes into every Messages API request and finally into `client.files.delete`.

```python
uploaded = client.files.upload(
    file=("contract.pdf", open("contract.pdf", "rb"), "application/pdf"),
)

response = client.messages.create(
    model="claude-opus-5-6",
    max_tokens=16000,
    messages=[{
        "role": "user",
        "content": [
            {"type": "text", "text": "What are the key terms and conditions?"},
            {"type": "document", "source": {"type": "file", "file_id": uploaded.id}},
        ],
    }],
)

client.files.delete(uploaded.id)
```

It runs on SDK 0.124.0 or later without a beta header, though not on Amazon Bedrock or Google Vertex AI.